**Decision guide: redirect or show a page when `idp_hint=claude` arrives**

This choice faces developers who add Claude as a sign-in option to a remote MCP connector with a Verified listing in the Claude directory. The feature is in beta, so parameters and behavior can change.

**What the parameter means.** `idp_hint=claude` comes from Claude. It is sent to your connector's authorization server when a person chooses to sign in with Claude, which tells your server that the person has already picked a login method. You can respond in either of two ways.

**Option A: redirect immediately.** Send the person straight to Claude's approval page, which shows your OAuth app's name and the details that the app asks for. No dedicated page is needed, because a page for these requests is optional. Pick this when you have no reason to put your site in front of the person before approval.

**Option B: show your own page first.** Pick this when you want people to see your site before Claude's approval page. The page holds one Claude button and your product's name.

| Your goal | Response to `idp_hint=claude` |
|---|---|
| Go directly to approval | Redirect to Claude's approval page |
| Have people see your site first | Show a page with one Claude button and your product's name |

**What follows either way.** After Claude's approval page, a new user goes through your sign-up steps, including your privacy policy and terms, and then your permission screen, where they allow Claude to access their account with you. They then return to Claude with the connector connected.

Neither option replaces the Claude button on your regular login page, which stays required whichever response you choose.